Returning to the conversation you had before branching in Claude Code requires only its name or its ID. Either one can be passed to `/resume`, as in `/resume <original-name>`, and the session is also still selectable in the session picker because branching changes nothing in it on disk. The ID is easy to find: it is shown next to the new branch's ID in the confirmation message that `/branch` prints when it creates the copy.